**Comparison: issue tools and article tools in the YouTrack plugin for Claude**

Two kinds of YouTrack content are within reach of the YouTrack plugin for Claude: issues, which record work, and knowledge base articles. Each kind has its own tools, the named operations that Claude can call. Setting the two groups side by side shows where they match and where the issue side goes further.

| Action | Issues | Knowledge base articles |
|---|---|---|
| Search | `search_issues` | `search_articles` |
| Read one item | `get_issue` | `get_article` |
| Create | `create_issue`, `create_draft_issue` | `create_article` |
| Update | `update_issue` | `update_article` |

The right-hand column is the complete set for articles, which have exactly four tools. Only issues have a separately named tool for drafts.

Issues have 13 tools in total when time logging is counted, five for finding and reading and eight for creating, changing and logging time. Those that have no article counterpart in the plugin's tool list fall into these groups:

- Additional reading tools are `get_issue_comments`, `get_issue_fields_schema` and `get_saved_issue_searches`.
- Comments are written with `add_issue_comment`.
- Assignees are changed with `change_issue_assignee`.
- Connections between issues are made with `link_issues`.
- Tags are handled by `manage_issue_tags`.
- Time is logged with `log_work`.

Comments illustrate how the plugin splits reading from writing on the issue side: one tool retrieves them and a different tool adds them.